**Shared cap: how a multiagent budget is counted**

A session budget in Claude Managed Agents (beta) belongs to the session as a whole. In a multiagent session, a coordinator agent delegates work to subagents that each run in a thread, a context-isolated event stream with its own model. All of those threads draw on one shared cap, and no per-thread caps exist. Consumption is priced thread by thread at the model that served it, so a coordinator and a worker on different models are charged against the same cap at different rates. The budget amount is expressed in cents: "500" means $5.